Retention settings for Claude in Microsoft Foundry determine what Anthropic keeps from calls to Claude made through Foundry. Anthropic configures these settings, and it does so for each Azure subscription. Questions about how a given subscription is configured can go to either of two contacts: the customer's Anthropic account team or the customer's Microsoft seller.